**D&B Finance Analytics in the Claude marketplace**

D&B Finance Analytics is listed in the Claude marketplace under the description "Commercial credit decisioning and portfolio risk workflows for AI." It enables AI-powered credit decisioning, portfolio monitoring and risk management workflows built on D&B data and analytics. Using it requires a D&B Finance Analytics license.

The listing addresses finance and credit teams and names five things the product lets them do. They can verify businesses, evaluate financial and predictive risk, accelerate credit decisions, monitor portfolio health, and take action. This work happens through AI assistants, agents and enterprise applications.

Four ingredients make up the product, as its listing describes it: D&B business intelligence, financial risk insights, predictive analytics and workflow capabilities. The stated purpose of combining them is to let organizations bring credit and portfolio management processes directly into AI-driven workflows.

Two named D&B assets sit underneath. The product is anchored by the D‑U‑N‑S® Number, which the listing calls a global standard, and it is powered by the D&B Commercial Graph™. On that basis the listing claims three benefits for organizations: less ambiguity, better consistency, and more confident commercial credit decisions at scale. These benefits are the listing's own claims about the product.